A school cafeteria ordering app adds sign-in middleware across its whole web server. Any request without a login cookie is now bounced to the sign-in page, including the route that receives updates about its menu-planning agent. After one such request, updates cease entirely.

Claude Managed Agents webhook delivery never follows redirects. A `3xx` response disables the endpoint immediately, on the first attempt, with no retry, and sets `disabled_reason` to `auto-disabled: endpoint URL returned a redirect (3xx)`.

The developer exempts the webhook route from the middleware so that the registered URL answers directly. Authenticity is checked through the signature instead: `client.beta.webhooks.unwrap()` in the Python SDK verifies the HMAC signature, and the handler can return `400` when it fails and `204` when it passes. The endpoint is then re-enabled from the Console. Events emitted in the meantime are not replayed, so current state must be fetched.